**Post-incident review: every session gone after a restart**

*An illustrative case for operators of self-hosted Claude Managed Agents, the option in which you host the service as well as the sandboxes.*

**What happened.** A team restarted the machine that ran `cma-server`. Afterward, the server had no agents, no sessions and no session history.

**Cause.** The server had been started with no database. `cma-server` serves the API, runs the agent loop, calls the inference provider whenever the agent needs the model, and stores agents, sessions and each session's history. When it has no database, it keeps that data in memory, and a restart erases it.

**Fix.** The team attached a database. The supported one is PostgreSQL 16 or later.

**Why the loss mattered.** The team had to store agents, sessions and session history on its own infrastructure, and that requirement is one of the reasons to choose self-hosted Managed Agents. Had it needed nothing more than tools running on its machines, self-hosted sandboxes would have been the right option, with Anthropic operating the service and its storage.

**A related gap.** During the review, one engineer assumed that Anthropic was watching the deployment for odd activity, because that engineer had read the security model for self-hosted sandboxes. That model does apply, but whatever it assigns to Anthropic passes to the operator of a self-hosted server. Securing the server, hosting memory stores and detecting unusual usage are among those duties.

**Actions.**
1. Confirm that a PostgreSQL database is in place before any server holds data that must outlast a restart.
2. Name an owner for each duty inherited from Anthropic's side of the security model.